`ANTHROPIC_CUSTOM_HEADERS` takes effect on every client that `anthropic.NewClient` builds in the Anthropic Go SDK v2, and so does `ANTHROPIC_WEBHOOK_SIGNING_KEY`. The Go SDK v1 read these two environment variables under a narrower condition: only when neither the environment nor a profile on disk held a Claude API credential.